Can a new customer buy prioritized, committed tokens per minute on the Claude API? Not through the earlier product. The way to pursue guaranteed capacity is a conversation with Anthropic's sales team, reachable at https://claude.com/contact-sales. The earlier product, the Priority Tier capacity commitment, is no longer available for purchase and belongs to the legacy service tiers feature. Organizations whose commitment is already in place aren't cut off early; they may go on using Priority Tier until their contract ends.